**Q: For Claude Desktop's Auto-connect, I've put our federation address in the Local intranet zone on the PCs. Is there a change on the AD FS server too, and does it have side effects?**

Yes to both. For AD FS to accept the Windows sign-in that **Auto-connect** (`oauth.autoConnect`, Claude Desktop 20.10192.0 or later) uses for a managed MCP server, run this in PowerShell on the AD FS server:

```powershell
Set-AdfsProperties -WIASupportedUserAgents ((Get-AdfsProperties).WIASupportedUserAgents + "Windows NT 10.0")
```

The command appends `Windows NT 10.0` to the existing `WIASupportedUserAgents` values. Its effect reaches beyond Claude Desktop: other browsers on Windows 10 and Windows 11 can then sign in with the Windows account as well.